A developer's appliance-warranty chat agent gets more expensive with every exchange, because his loop resends the system prompt and the full history each turn and pays to process all of it again.

Prompt caching on the Claude API addresses this: later requests read the repeated start of the prompt from a cache. Anthropic measured the same pattern on tau2-bench retail, whose public harness, as shipped, sends the entire conversation uncached on every turn. With Claude Sonnet 5 at default effort, two cache breakpoints were added, one on the system prompt and one on the latest message. That is the configuration the `cost-optimize` command had produced in an earlier run. Cost per task dropped from $0.223 USD to $0.062 USD, a saving of 72%. For his multi-turn agent, those same two positions are the ones to try.